To stop a Claude Managed Agents (beta) agent from starting dynamic workflow runs in future sessions, state the off setting explicitly in `agents.update()`. A `null` won't do it, since that restores the default, and the default is enabled. Inside the agent's `multiagent_20261001` block the two values have opposite results:

```text
workflows: null                    -> default, dynamic workflows enabled
workflows: {"type": "disabled"}    -> dynamic workflows off
```

The second form is the switch. It lasts until a later update enables `workflows` again.